To show where answers came from, the developer of a beekeeping advice app wrote a routine that splits each article on periods, numbers the pieces and asks the model to name the numbers it used. Abbreviations such as "approx." keep breaking the splitter.

That routine can be removed. The Claude API citations feature, available on all active Claude models, has a plain text document type that is best for simple text documents and prose. The API chunks plain text into sentences automatically, so the article is sent whole:

```json
{
  "type": "document",
  "source": {
    "type": "text",
    "media_type": "text/plain",
    "data": "Inspect hives on a warm day. Avoid opening them in rain."
  },
  "citations": { "enabled": true }
}
```

Citations for plain text locate a passage by character indices. Counting begins at 0, so the first character of the article is position 0, and the end index is exclusive.